**Where do I put the handler for Claude's code execution tool?**

I've built plenty of tools on the Messages API: Claude asks for a tool, my handler runs it, and I return a `tool_result`. I added code execution and assumed I need a handler that runs Claude's Python and sends back the output. What should that handler look like?

**Answer:** There isn't one to write. Code execution is a server tool, which means a tool that runs on Anthropic's infrastructure instead of yours. Claude's Python runs in a container on Anthropic's side, so you write no handler for it and your code sends back no `tool_result`. You add the tool's entry to the `tools` list and send the request, and you usually get the finished answer in return.